To time each review, a hiking-trail app joins the finishing event to the starting event for its agent-written trail guides. The join broke on guides that an editor had stopped early.

In Claude Managed Agents (beta), a grader scores each iteration of an outcome, which is a task plus a rubric. The `span.outcome_evaluation_end` event normally points to its start event through `outcome_evaluation_start_id`. A `user.interrupt` during an active outcome emits that end event with `result: "interrupted"` even if evaluation hadn't started, and then the field is an empty string instead of an event ID. An interrupt sent while paused at the session budget is ignored.

Check the value before using it as a key. In Python, with the event's JSON as a dict and the app's own `starts` map:

```python
start_id = event["outcome_evaluation_start_id"]
start = starts[start_id] if start_id != "" else None
```